Some design expertise reaches a task without anyone typing a command, because Claude draws on it automatically whenever it is relevant. Evaluating designs falls to `design-critique` and caring for tokens and component libraries to `design-system-management`. Microcopy belongs to `ux-writing`, WCAG audits to `accessibility-review`, interviews and surveys to `user-research`, and developer documentation to `design-handoff`. These six pieces of domain knowledge are called skills, and they ship in Anthropic's Design plugin in the `anthropics/knowledge-work-plugins` repository.